`read_console` and `read_network`, optional members of the Claude API's browser use tool (`browser_toolset_20260801`), return a tab's console entries and network requests, but their history has a starting point. Entries exist only from the moment your browser automation attached to the tab. A tab that was already open before the attachment may have made requests or logged messages that neither member can report. An empty result from either call is therefore not evidence that such a tab had no traffic.